The address `https://claude.ai/login` is the Sign-on URL to enter when connecting Claude to Microsoft Entra ID for SAML single sign-on (SSO). Two other values accompany it, the Identifier (Entity ID) and the Reply URL (ACS URL), and both come from the WorkOS setup flow in Claude's Identity and access settings. To enter all three, open the Claude application in Entra, click **Single sign-on → SAML**, and fill in **Basic SAML Configuration**.